An organization that wants Claude activity in its SIEM, the system it uses for security information and event management, receives that activity as a stream through OpenTelemetry. The same organization's admins can limit spending, decide access team by team and set tool permissions per department. Anthropic offers all of this as the administrative tools for Claude's Team and Enterprise plans.